**Onfire connector for Claude: tool names for prospecting and contact enrichment?**

Eight tools in the Onfire connector's list fall under prospecting, research and enrichment. For prospecting, there are `ai_prospecting` and `ai_prospecting_field_glossary`. Account research is represented by `account_research`. On the contact and matching side, the connector has `contact_data_enrichment`, `deanonymize_emails`, `match_person` and `match_company`, and `detect_warm_intros` completes the group. Onfire, an AI revenue-intelligence platform for selling to technical buyers, says in its Claude marketplace listing that the connector can rank buyers and champions, enrich contacts with verified emails and phones, and build account research briefs.